**Decision guide: does the PDF Viewer demo connector fit the task?**

The Claude marketplace on claude.com lists a connector called PDF Viewer. Three questions help in deciding whether to use its "Add to Claude" link.

**1. Is the goal to view a PDF?**
Rendering PDFs is the function that the listing describes, and it calls the viewer interactive. Its tool list matches that narrow purpose: there is one tool, and its name is `display_pdf`. Someone who needs a range of tools for different jobs will find only that entry listed.

**2. Is the PDF at an allowed address?**
The connector renders documents only from a limited set of allowed URLs, that is, web addresses it's permitted to load from. According to the listing, the limit is there for security reasons. The example it offers is arxiv.org. A reader who wants to open a PDF hosted on arxiv.org is working with the very site that the listing names. A reader whose PDF sits at an address outside the allowed set can't expect PDF Viewer to render it.

**3. Is a demo acceptable?**
The listing presents PDF Viewer as a demo, using the word at the start of both its short summary and its fuller description.

When all three answers are yes, PDF Viewer matches the task as its listing describes it. A no to the second question rules the connector out for that document, because the security restriction on URLs determines which PDFs it renders.